Rosa runs a commercial cleaning company and has a list of office managers she wants as clients. She has tried AI-written emails before and disliked how obviously machine-made they sounded. The outreach-composer skill, part of Anthropic's Small Business plugin in the anthropics/knowledge-work-plugins GitHub repository, is built for this job. It writes prospect outreach and follow-up sequences meant to sound like the owner wrote them, not like an AI did.

The skill does five things. It learns a voice profile, a record of how the owner writes, from the owner's own sent mail. It grounds every message in something specific about that prospect. It builds the follow-up sequence behind the first message. It queues every send for the owner's approval. It logs each touch, meaning each contact with the prospect, to the CRM, the system that tracks customer relationships.